Consider a developer whose key covers the whole organization and who wants to try a beta feature through the Claude Messages API using cURL. Both conditional header rules apply at once. The beta feature calls for its ID, and the organization-scoped key calls for a `wrkspc_...` workspace ID, because this is not an Admin API request (those refuse the workspace header). Added to the three basics, `Content-Type`, `x-api-key` and `anthropic-version`, the two extras `anthropic-beta` and `anthropic-workspace-id` bring the total to five.